The Marketing plugin for Claude Cowork is a bundle of skills for content and campaign work. It covers creating content, planning campaigns, analyzing performance across marketing channels, keeping brand voice consistent, tracking competitors, and reporting on what's working. The user describes the task, and the relevant skill runs. For turning a webinar into a blog post, LinkedIn thread, and social posts, the plugin is optional: the prompt works without it, so someone whose admin manages plugins and hasn't yet made it available can skip that step.